**Code review: a shell request hook for the self-hosted Agent Proxy**

A request hook is the `request` executable that the self-hosted Agent Proxy runs before Anthropic checks a request; exit 0 passes and exit 2 blocks. This draft should block requests containing a marker string.

```sh
#!/bin/sh
read line
cat | grep -q 'BLOCK-ME' && exit 2
exit 0
```

**It fails open.** If `grep` is killed, the script reaches `exit 0`, and the proxy passes the request. Each read and command needs `|| exit 1`. The pipeline should go, because in `sh` its status is that of the final command only. Of `grep`'s codes, only 1 means that nothing matched.

Revised:

```sh
#!/bin/sh
IFS= read -r line || exit 1
if [ "$CLAUDE_AGENT_PROXY_BODY_TRUNCATED" != 0 ]; then
  echo 'body too long to check' >&2 || exit 1
  exit 2
fi
LC_ALL=C grep -q -F 'BLOCK-ME'
case $? in
  0) echo 'blocked by policy' >&2 || exit 1; exit 2 ;;
  1) exit 0 ;;
  *) exit 1 ;;
esac
```

**Reading.** After the request line, a single command consumes the headers and body. A second read of standard input could miss them. The revision never consults `Content-Length`, which is right, because chunked bodies arrive without that header. A truncated body is blocked, as the proxy would forward all of it.

**Before adding method or path rules.** Parse the way the proxy forwards: treat input as bytes, end lines at CRLF and nowhere else, and divide the request line only at the ASCII space. A port of this hook to Go should parse queries with `url.ParseQuery` and block whenever that call returns an error.